A church's media volunteer wants automatic text on screen during Zoom services. In the congregation's Windows app he switched on the option for someone to type captions, assuming it would start the automatic text too. It did not, and when he tried to change settings as an ordinary attendee, he could not.

The Windows Meeting SDK captions guide in the Zoom plugin (anthropics/knowledge-work-plugins) warns about both points. Manual captions, typed by a person the host assigns, and live transcription, which is automatic speech-to-text with optional translation, are separate features, so a developer enables the one that is needed. The guide's examples use different calls on the `IClosedCaptionController` held in `g_captionController`:

```cpp
// Manual captions
err = g_captionController->EnableCaptions(true);
err = g_captionController->EnableMeetingManualCaption(true);

// Live transcription
err = g_captionController->StartLiveTranscription();
```

The guide also notes that most enable/disable operations require host privileges.